**A colleague's hill-climb report has a NARRATIVE panel and mine doesn't. Am I missing information?**

You have the same content in a file. The NARRATIVE panel belongs to the full report viewer for Claude eval hill-climbs, and what it renders is `narrative.md`. If you are working without the full viewer, for example with the lite report, open `narrative.md` directly. It holds the current status table of rounds, followed by a short paragraph on which variant is winning and why. Whichever way it is read, the file needs to be kept current after every scored round. That lets you, or a session that resumes the loop later, read the state of play at any point in one screen.